**Can my CLI let users finish Sign in with Claude on their phone?**

*The tool would print a link and wait. The user opens it on whatever device is handy, and the CLI picks up the result. Seems convenient, right?*

Avoid that design. Sign in with Claude, a beta feature for signing users in to your application with their Claude account, carries a specific warning for apps that wait for the sign-in's result. Desktop, mobile and CLI apps are all examples. For such an app, the sign-in must be completed on the device that runs it. If it isn't, someone else can be signed in as your user. For your tool, that means finishing the flow on the same machine where the CLI is running.